Cloud architect Yuki supports business units that buy Claude through different vendors, and she needs to know which account details to collect for each. In the Claude apps gateway, the `upstreams` list in `gateway.yaml` names where inference goes, and the keys differ by `provider`. Anthropic's example configuration sets these:

```yaml
upstreams:
  - provider: anthropic
    auth:
      api_key: ${ANTHROPIC_API_KEY}
  - provider: bedrock
    region: us-east-1
    auth: {}
  - provider: mantle
    region: us-east-1
    models: [claude-opus-4-8, claude-opus-4-7, claude-haiku-4-5]
    auth: {}
  - provider: anthropicAws
    region: us-east-1
    workspace_id: wrkspc_...
    auth:
      api_key: ${ANTHROPIC_AWS_API_KEY}
  - provider: vertex
    region: us-east5
    project_id: example-prod
    auth: {}
  - provider: foundry
    resource: example-foundry
    auth: { use_azure_ad: true }
```

Only `anthropic` and `anthropicAws` carry an `auth.api_key` here. The `bedrock`, `mantle` and `vertex` entries use an empty `auth: {}` with a `region`; `mantle` adds a `models` list, `vertex` a `project_id`, and `anthropicAws` a `workspace_id`. The `foundry` entry names a `resource` and sets `use_azure_ad: true`. Yuki deletes the entries a unit doesn't need.